An open-source maintainer, Rafael, keeps getting the same question about his Claude Code slash command: which programs do I truly need, and which only unlock extras? He would like the answer written down inside the command file itself.

The marketplace-considerations reference of the command-development skill, in the plugin-dev plugin of anthropics/claude-plugins-official, recommends documenting dependencies in an HTML comment. The comment separates required tools from optional ones and notes that feature availability depends on what is installed. Its example reads:

```markdown
<!--
DEPENDENCIES:
  Required:
  - git 2.0+: Version control
  - jq 1.6+: JSON processing

  Optional:
  - gh: GitHub CLI (for PR operations)
  - docker: Container operations (for containerized tests)

  Feature availability depends on installed tools.
-->
```

The required entries carry minimum versions, git 2.0+ and jq 1.6+. The optional entries, gh and docker, each state what they are used for: PR operations and containerized tests. Rafael can list his own tools in the same two groups.